**Q: I've been asked to roll out Claude on Google Cloud (Google managed) for my team. What's the overall shape of the work, and how will I know it's finished?**

Plan on three stages. First, one person prepares the Google Cloud project, and that happens only once. Second, every team member sets up access for their own account. Third, each of them points the app they work in, Claude Code or Claude Desktop, at that project. With Claude Code the finish line is easy to check: it replies to a message, and running `/status` displays your project ID.